Folder paths and a user name are among the session details that Claude Desktop on 3P sends to Microsoft Foundry in any request that asks the provider for a safety review. The review looks at the actions Claude takes and stops those it considers risky. Asking the model provider for this check is part of how sessions run in **Auto mode**.